In S&P Global's data, X.AI LLC (C_1863863313) is the legal entity behind xAI, and Adept AI Labs Inc. (C_1780739313) is Adept AI. Runway AI, Inc. (C_633706980) corresponds to Runway ML, Character Technologies, Inc. (C_1829047235) to Character.ai, and Together Computer, Inc. (C_1860042219) to Together AI. The codes in parentheses are `company_id` values. Because familiar brands sometimes fail to match legal entity names, these five mappings are recorded in the alias table of the S&P Global plugin's funding-digest skill.